Multi-agent systems introduce overhead, Anthropic warns in "Building multi-agent systems: When and how to use them" (January 23, 2026). Every additional agent is another potential point of failure, another set of prompts to maintain and another source of unexpected behavior. Anthropic observed teams that built elaborate systems with separate agents for planning, execution, review and iteration. Those teams then discovered that context was lost at each handoff between agents and that more tokens went to coordinating than to executing.